An architecture firm's in-house lawyer wants to know two things before designers upload drawings to a new AI tool: will the supplier learn from them, and can its employees read them? The vendor-ai-review skill in the ai-governance-legal plugin of Anthropic's claude-for-legal repository treats these as two core terms. Under training on our data, the review checks whether the vendor uses customer inputs to train, fine-tune or improve models, whether there is an explicit opt-out or prohibition, and whether training is opt-in or opt-out by default. Under confidentiality of inputs, it checks whether prompts, documents and data are confidential, and whether any "quality review" or human-review carveouts would let vendor staff read inputs. The skill notes that an acceptable use policy alone cannot answer such questions, so the lawyer needs the AI addendum or service agreement.